**Q: I validate project IDs from the Compliance API by checking that they start with `claude_proj_`, and now some start with `chan_`. Are those bad records, or a different type I can detect from the prefix?**

They are valid records, and the prefix check should go. The project `id` returned by `GET /v1/compliance/apps/projects` (List projects) is opaque, and more than one prefix is in use, including `claude_proj_` and `chan_`. Compare identifiers as whole strings, without splitting off or interpreting the prefix.

To learn what kind of project you have, read the boolean `is_coordinated` field on the same object. When it is true, the project's conversations are remote sessions, and when it is false, they are chats.